**How to create an encrypted backup before a Kubernetes upgrade of self-hosted Claude Managed Agents**

An upgrade of self-hosted Claude Managed Agents that includes a migration changes the database schema irreversibly, so you take a backup after stopping your servers. The dump contains all session history in plain text. For that reason it goes straight into `age`, an encryption tool, and is written to disk encrypted.

1. If you have no backup key yet, generate one and derive its public half:

   ```bash
   age-keygen -o cma-backup.agekey
   age-keygen -y cma-backup.agekey > cma-backup.agepub
   ```

2. Move the private key, `cma-backup.agekey`, to a place separate from your backups. No restore is possible without it. Leave `cma-backup.agepub` in the directory where you are working, since the backup command reads it from there.

3. Open the server values file, `cma-server-values.yaml`, and find the connection string. Use `migrate.database.url` when it is set and `database.url` otherwise. Remove any password from the string, because the command asks for it at a prompt. If the string contains a certificate path, change it to a copy of the certificate on the machine you are using.

4. Run the dump, putting the number of the release you are leaving in place of `<old-version>`:

   ```bash
   set -o pipefail
   PGSSLMODE=require pg_dump -d '<connection-string>' -Fc \
     | age -r "$(cat cma-backup.agepub)" -o cma_server-<old-version>.dump.age
   ```

The upgrade machine needs `age` 1.4.0 or later and a `pg_dump` whose major version matches the database server (16 or later). A mismatched `pg_dump` can cause a restore to fail.